With AI help, Noor built a scheduling tool for her community theater in a weekend. It is ready to release, but she has doubts about whether it should go out, and no plan for learning whether volunteers find it useful afterward. Since AI wrote much of it, she half feels the outcome is not hers.

AI Fluency for Builders, a Claude Academy course, covers this under Diligence, one of the four competencies of the 4D Framework with Delegation, Description and Discernment. The 1-lesson module Tying it all together teaches builders to take full ownership of what they ship, from whether it should exist to whether it is serving users after launch. Noor would learn to make one of three calls: ship it, fix it or stop it. Feedback loops and tests serve as her safety net in that decision.